If a Model Context Protocol (MCP) server is down, or turns away the credential it was given, a Claude Managed Agents (beta) session starts anyway and stays usable. The problem shows up in the session's events. A developer finds out which server failed by reading `mcp_server_name`, and the same event includes a `retry_status`. The event to watch for is `session.error`.